While wiring Claude to a radio station's playlist server, a developer supplies Anthropic with an OAuth client secret. In the team's list of secrets, the developer marks it "seen only by us and Anthropic's backend, since the connection is encrypted."

The entry is wrong for an MCP tunnel in Claude Enterprise. The tunnel's TLS session protects only the hop from Anthropic to your proxy. A credential that you send to Anthropic, such as a token for your MCP server or an OAuth client secret, can be read by Anthropic's content delivery network (CDN), and the TLS session doesn't prevent that.

Two cases need separate lines in the list. Credentials inside MCP requests on the Anthropic-to-proxy hop are unreadable to a system that only forwards or logs that hop. Credentials on their way to Anthropic are readable by the CDN, as are tool arguments and results.